An agent may need a capability specific to a developer's own application, and Claude Managed Agents lets the developer define a tool for it. These are called custom tool definitions. Not every tool has to be written by hand, since the product also ships a built-in toolset. Permission policies, a related Managed Agents feature, include policies on custom tools as well.